A port inventory of a self-hosted Claude Managed Agents server can show up to three numbers under default addresses. Port 9464 on `localhost` appears only if the Prometheus metrics endpoint was turned on. Port 8410, bound to every interface, appears only if the listener for the egress gateway was turned on. Port 8400 on `127.0.0.1` is there from the start, limited to the same machine, and carries API requests plus the console webpage when the console hasn't been turned off. The setting that moves that address and port is `server.addr`.